Cowork usage tags reach an organization through its telemetry collector, the system that receives usage data from Claude Desktop. After an admin defines tags with the `usageTags` key in the Claude Desktop configuration, the collector receives each Cowork project's tag values along with that project's usage. A project with a client tag filled in, for instance, has its client value delivered with its usage. The feature is in beta for Claude Desktop on third-party clouds.